**Didn't all the participant cutout shapes ship together with the first release of Zoom's Layers API?**

No, they came in stages. A cutout is the shape in which a participant's video is drawn. According to the version history in the Zoom plugin's Layers API reference (anthropics/knowledge-work-plugins), the core Layers API arrived in Zoom client 5.9.0. `cutout: "person"`, which removes the background, followed in 5.9.3. `cutout: "rectangle"` came in 5.11.0, and the `"circle"`, `"square"` and `"verticalRectangle"` cutouts arrived in 5.11.3. The version history lists SDK version 0.16 of the Zoom Apps SDK for all of these, so the client version is what differs between them.